An engineer at a freight company maintains a shipment-tracking assistant and has been asked to put its Claude data under a key from the company's Azure vault. She wants to know what to confirm on the Anthropic side before she books time with the cloud team.

The feature is customer-managed encryption keys (CMEK) with Azure Key Vault, and it has prerequisites in Claude. CMEK must be turned on for the Anthropic organization. The Compliance API must be on, and Anthropic must have approved the organization for Access Transparency.

Her own role matters too. On Claude Platform, the person doing the setup must be an Organization Admin. On Claude Enterprise, that person must be an Owner or Primary Owner. If she holds none of the applicable roles, a colleague who does has to handle the Claude side.